**Two `sessions.events.send` requests for one chat message**

*My handler calls `sessions.events.send` exactly once per user message, yet the OpenTelemetry trace of my Claude Managed Agents chat request shows two send requests, one after the other. Am I double-posting?*

If the agent used a custom tool in between, no. The first `anthropic.sessions.events.send` request is yours, carrying the user's message to the session. The second comes from the Anthropic SDK's session tool runner, the helper that lists and streams the session's events, runs your custom tools, and returns their results through the same `sessions.events.send` call.

You can confirm this from the order of the spans: an `anthropic.custom_tool_use` span, such as `anthropic.custom_tool_use list_issues`, runs just before the second send. With SDK tracing on, the runner's list and stream requests have client spans too.